**Archive Session Thread (Managed Agents on Amazon Bedrock, beta)**

Archive Session Thread is an endpoint of the Claude API's beta Managed Agents feature on Amazon Bedrock. It archives a single thread, meaning one execution thread inside a session. The call uses the POST method, and its path names the session first and the thread second, ending in `/archive`:

```
POST /anthropic/v1/sessions/{session_id}/threads/{thread_id}/archive
```

A successful call answers with status 200 and the session thread object for that thread.